**I heard the legacy reports are fresher and go back further. Is that true for `user_usage_report` on Claude Enterprise?**

No, that advice is about different endpoints, the legacy Admin API reports. Claude Enterprise has four legacy reports of its own under `/v1/organizations/analytics/`: `usage_report`, `cost_report`, `user_usage_report` and `user_cost_report`. They carry the same limits as the newer Usage and Cost Analytics endpoints (beta). The earliest date is 2026-01-01, the lookback is 456 days, and data arrives with a 4-to-24-hour delay.

Switching to one of these four therefore won't give you same-day numbers or anything from before 2026.